**Trimming the agent toolset to what a task needs**

An agent in Claude Managed Agents (beta) doesn't have to keep every tool that comes with the agent toolset. When the job never calls for searching or fetching pages, as with reading contracts, those two tools can be disabled individually in the agent definition. The Python SDK call below does so through the toolset's `configs` list.

```python
agent = client.beta.agents.create(
    name="Contract Reviewer",
    model="claude-opus-5-6",
    tools=[
        {
            "type": "agent_toolset_20260401",
            "configs": [
                {"name": "web_search", "enabled": False},
                {"name": "web_fetch", "enabled": False},
            ],
        },
    ],
)
```